Hannah, a DevOps engineer at a language school, packages a class-recording bot into a container. The bot joins its meetings, but there is no sound at all.

The Zoom plugin's Meeting SDK Linux reference (partner-built, in anthropics/knowledge-work-plugins) lists this case as "No Audio in Docker". Its fix for a Zoom Meeting SDK app is to create a configuration file, `~/.config/zoomus.conf`, before running the app:

```bash
mkdir -p ~/.config
echo -e "[General]\nsystem.audio.type=default" > ~/.config/zoomus.conf
```

The resulting file has two lines:

```
[General]
system.audio.type=default
```

Timing is part of the fix, because the file has to exist before the app runs. The reference's Ubuntu Dockerfile handles this by writing `zoomus.conf` in a `RUN` step during the image build, and Hannah can add the same step to her own Dockerfile.